**One reviewer that screens commands and lints its edits**

Grace maintains a design system's component library. Her review helper in Claude Code runs shell commands and occasionally fixes files. She has been approving commands by eye and running the linter herself afterward, and she assumes automating both would take two helpers.

One subagent is enough, because its frontmatter can combine several hooks, which are commands run at lifecycle events while that subagent is active:

```yaml
---
name: code-reviewer
description: Review code changes with automatic linting
hooks:
  PreToolUse:
    - matcher: "Bash"
      hooks:
        - type: command
          command: "./scripts/validate-command.sh"
  PostToolUse:
    - matcher: "Edit|Write"
      hooks:
        - type: command
          command: "./scripts/run-linter.sh"
---
```

The `PreToolUse` hook validates Bash commands before they execute, and the `PostToolUse` hook runs the linter after file edits. On macOS and Linux both scripts must be executable. A project-level subagent also needs the workspace trust dialog accepted for the folder containing its file.